**Can my script tell that Claude Code launched it? I'd like different output in that case.**

Check the `CLAUDECODE` environment variable. Claude Code sets it to `1` in the subprocesses it spawns: Bash and PowerShell tools, tmux sessions, hook commands, status line commands, and stdio MCP server subprocesses.

```bash
echo $CLAUDECODE
```

The signal is broad. IDE extensions also set `CLAUDECODE` in their integrated terminals, and it is present inside stdio MCP servers. If what you need to know is whether a tool call or hook spawned the current process directly, as opposed to it running inside a stdio MCP server that Claude Code started, read `CLAUDE_CODE_CHILD_SESSION` instead.